A film-production app has two equipment rentals pending a producer's sign-off. She types a question about catering instead, the agent's thread turns active, and the app marks both rentals as settled. Neither was.

In Claude Managed Agents with async tools (beta, header `managed-agents-2026-04-01`), a thread goes from `requires_action` to `running` when you answer the last call that waits on you, but other input can do it sooner. An answer to just one of several calls can, and so can an accepted message such as the producer's, a message from inside the session, or an update that removes a waiting call's tool. The thread can then go idle again with no response from the agent.

The app shouldn't treat `running` as sign-off. At the next idle with `requires_action`, it can rebuild its pending list from `stop_reason.event_ids`, which names every call then waiting.